**Q: I've put a lot of contracts into the renewal-tracker skill's register. I assume it gets overwritten when I update the commercial-legal plugin, so I'll have to re-enter everything?**

That assumption is mistaken. The renewal-tracker skill in Anthropic's claude-for-legal repository keeps its renewal register, the YAML file of contracts and their cancellation deadlines, in the config directory, and that location is chosen so that the file survives plugin updates. The path is:

```
~/.claude/plugins/config/claude-for-legal/commercial-legal/renewal-register.yaml
```

Reading this file is the first step in the skill's instructions, before it reports on upcoming deadlines or missed ones.